`claude_project_document_uploaded` is an activity type in the Claude Compliance API that is useful after a project document has been deleted and only its metadata is needed. The record identifies the person who uploaded the document, the time of the upload, and the project that received it. It leaves out the document's name, so the name cannot be recovered from this record.